Anthropic's AI agents solutions page, at claude.com/solutions/agents, is a product page that presents Claude as a model for building AI agents. Under the headline "Make AI agents your unfair advantage," it says that agents built with Claude can plan, act, and collaborate more effectively. It also promises "superior reasoning and human-quality responses." These are Anthropic's own descriptions, made about Claude in general rather than about a named model version.